A podcast producer records panel discussions through a Zoom call embedded in her own dashboard. She asks her developer to show who is talking, flag camera and screen-sharing changes, and log statistics for each kind of media.

The Zoom Meeting SDK Web Component View emits two events per media type, as listed in the partner-built Zoom plugin's Component View skill in anthropics/knowledge-work-plugins:

- Audio: `active-speaker` (the current active speaker) and `audio-statistic-data-change`.
- Video: `video-active-change` (video state changed) and `video-statistic-data-change`.
- Screen sharing: `active-share-change` and `share-statistic-data-change`.

The developer subscribes to each with `client.on()`, where `client` is the instance from `ZoomMtgEmbedded.createClient()`, and every callback receives a payload.

```javascript
client.on('active-speaker', (payload) => {
  console.log('Active speaker:', payload);
});

client.on('active-share-change', (payload) => {
  console.log('Share status:', payload);
});
```

All three statistics events end in `-statistic-data-change`, prefixed by `audio`, `video` or `share`.